`/policy-lookup` is the slash command for the policy-lookup skill in Anthropic's human-resources plugin (repository anthropics/knowledge-work-plugins). Its usage line is:

```
/policy-lookup $ARGUMENTS
```

The argument names a policy topic, such as PTO (paid time off), benefits, travel or expenses. The skill's description also lists plain-language triggers, among them "what's our PTO policy", "can I work remotely from another country" and "how do expenses work", along with any question about benefits, travel, leave or handbook rules.